"Worst-bucket-first" describes the order in which the per-round analyzer picks its target when a Claude-powered app is hill-climbed on an eval, that is, run against a fixed eval, changed, and run again. Each round the analyzer looks for the "single behavior that most often costs the grade", so it goes after the biggest group of failures that share a cause. Under that ordering it never gets to a long tail of many small groups, each of which costs only one or two cases.